**Q: When a new MCP group gets approved, does someone have to wire up repos, hosting and DNS by hand forever, or is there a plan for common tooling?**

There is a plan. Among the initial deliverables of the Model Context Protocol (MCP) Infrastructure Working Group are automating group setup and routine repository administration, and providing shared workflows for hosting, deployment, DNS, and supporting resources.

Group setup means arranging repositories, permissions, email, meetings, and other resources for approved MCP groups. Supporting resources means compute, storage, credentials, and other infrastructure that MCP needs now or adopts later. The work serves the MCP project itself; infrastructure for individuals, companies, or third-party MCP deployments is out of scope.